`error.details.error_code` in a Claude Tag API error is an open set that might gain values at any time. When the code is one your program doesn't recognize, handle the response by its HTTP status. Six `type` fields are open in the same way: those of a guest policy, a reply mode, a setting's source, a Bundle target, a credential's authentication, and a domain entry's action. Accept unfamiliar values as plain strings without failing. The API is a beta available to Claude Enterprise organizations only.